A product manager learns that her team shipped an app with a bundled typeface but left out the copyright notice and license text, and she asks what happens when a rule like that is missed. For fonts under the SIL Open Font License 1.1, which Anthropic reproduces in THIRD_PARTY_NOTICES.md in its anthropics/skills repository, the termination clause is one sentence: "This license becomes null and void if any of the above conditions are not met." The word "any" covers each of the five conditions: no selling the font by itself, including the notice and license with each bundled copy, respecting Reserved Font Names, limits on promoting with the authors' names, and distributing under this license only. Her team's omission falls under condition 2.